**Q: I created a worktree myself with `git worktree add` and ran Claude Code inside it. My status line script reads `worktree.name` and gets nothing. Isn't that field supposed to cover every worktree?**

No, and that is why it comes back empty. In the JSON that Claude Code passes to a status line script, the `worktree.*` fields are present only while the session is in a Claude Code worktree session.

For a linked worktree created with `git worktree add`, read `workspace.git_worktree`. It holds the git worktree name whenever the current directory is inside a linked worktree, and it is populated for any git worktree:

```json
{
  "workspace": {
    "git_worktree": "feature-xyz"
  }
}
```

The field is absent in the main working tree, so your script should handle the case where it is missing.